A seasonal warning, a benchmark, or notice of a relevant code change has value to a cold prospect even if no sale ever follows. Sending that kind of item with no request attached is the job of the third of four cold outreach messages, and the lack of an ask is why recipients read it. Business owners tend to leave this step out, although it succeeds more often than the others. Both claims come from Anthropic's Small Business plugin, whose outreach-composer skill schedules this message for day +11 with an 80-word ceiling.